**Worked example: choosing Claude for Small Business partner webinars**

Suppose an owner uses RingCentral, Apollo, and Gusto, and wants to pick sessions from the webinar series that Anthropic announced for Claude for Small Business. In the series, 14 technology partners would each host a free, live webinar on their connector between late September and November.

**Step 1: Read the announced schedule.** September had Notion on the 25th. October had RingCentral (1), Zoom (8), monday.com (12), Expensify (13), Apollo (15), HubSpot (20), Gusto (21), Zapier (22), Xero (27), Clay (28), and TikTok (29). November had Alignable (5) and Atlassian (17). Anthropic said more would be added.

**Step 2: Match tools to dates.**

- RingCentral falls on Oct. 1. Its partner statement says that a voicemail or chat message left after hours becomes a qualified lead with a reply drafted by morning, and that every RingCentral customer gets this.
- Apollo falls on Oct. 15. By Apollo's account, the owner describes once who they sell to, and its GTM (go-to-market) engine builds a ranked prospect list and drafts outreach for approval.
- Gusto falls on Oct. 21. Payroll is Anthropic's example of a workflow that stops short of the last step: Claude stages it in Gusto for the owner to submit.

**Step 3: Know what a session includes.** Each webinar shows what the connector can do inside Claude, explains how data moves between the tool and Claude, and has attendees run a workflow live before it ends. The data topic relates to a concern Anthropic reported with the fall release of 43 workflows and 27 new integrations: half the owners surveyed on its spring Claude SMB Tour called data security their biggest hesitation about using AI.